A clinical development director wants to see what is coming behind his team's candidate and learn from programs that collapsed. Two tables in the competitive map from the asset-comps skill, in Anthropic's GitHub repository anthropics/life-sciences, cover these questions.

Pipeline is one table ordered latest stage first, with columns for drug and company, mechanism, stage, key data and timeline. A program already described earlier in the map appears with only its name and stage. The exception is a program sharing a group row in the Main rivals table, whose Pipeline row carries its cited figures.

Withdrawn/Failed is also one table. Its columns are drug and company, what happened and why, and the lesson for the subject asset, meaning the drug being assessed. Both tables put source links in the cells, so the director can trace each entry.